**Tying a tool span to its Managed Agents session and thread**

When a tool runs inside a Claude Managed Agents session, its OpenTelemetry tool span names that session in `anthropic.session.id`. A tool used on the Messages API, or run by the Messages tool runner in the Anthropic SDK, belongs to no such session, so its span lacks the attribute. For a tool use on a thread other than the primary one, the session tool runner's SDK spans also record the session thread ID, in `anthropic.session.thread.id`. Primary-thread tool uses omit it, and so do tool spans from anything other than the session tool runner.